An SEO-audit product keeps a reliability chart of its recurring site crawls on Claude Managed Agents. The developer pairs start and finish notices by comparing timestamps, and cannot explain why crawls that support staff launch by hand never appear.

The crawls are runs of a scheduled deployment, reported by three webhooks: `deployment_run.started`, `deployment_run.succeeded` and `deployment_run.failed`. These fire for scheduled runs only. Manual runs emit no `deployment_run.*` events, which accounts for the missing entries.

Timestamp matching is unnecessary: `.succeeded` and `.failed` carry the same `data.deployment_run_id` as the run's `.started` event. Keying on it also tolerates unordered delivery. Here `event` comes from `client.beta.webhooks.unwrap()` in the Python SDK, and `runs` is the app's own dictionary:

```python
data = event.data
if data.type.startswith("deployment_run."):
    runs.setdefault(data.deployment_run_id, set()).add(data.type)
```